Seeing the final wording of a Model Context Protocol (MCP) server prompt means seeing it with its parameter values filled in. A developer may want to confirm, for instance, where a document id ends up once it replaces the `{doc_id}` placeholder in a Python f-string. The exact messages bound for Claude, with parameters interpolated into the text, are shown by the MCP Inspector when a prompt is tested there.